The author of a command-line debugging tool wants to print the HTTP body of a Claude API reply line by line, handling the reading himself. He also wants to be sure that no response is left open when a run ends.

For this, the Anthropic Python SDK offers `.with_streaming_response`, which lets the application stream the response body on its own terms. It is used as a context manager, meaning inside a `with` block:

```python
from anthropic import Anthropic

client = Anthropic()

with client.messages.with_streaming_response.create(
    max_tokens=1024,
    messages=[{"role": "user", "content": "Hello, Claude"}],
    model="claude-opus-5-6",
) as response:
    print(response.headers.get("request-id"))

    for line in response.iter_lines():
        print(line)
```

The tool reads the `request-id` header first and then walks the body with `iter_lines()`. The `with` block is mandatory, because it is what ensures that the response gets closed reliably.